During code review, Svetlana, a platform engineer at a travel company, notices a teammate's parser for label information on Claude chat attachments. It switches on the result type, and its default branch files anything unexpected under "no label."

The parser handles `purview_sensitivity_labels`, the field in the Claude Compliance API's Get file metadata response (`GET /v1/compliance/apps/chats/files/{claude_file_id}`) that holds a file's Microsoft Purview sensitivity labels from upload time. The field is one of Found, NotApplicable, Unreadable, NotChecked or null. A `type` value that the caller does not recognize should be treated as an answer that is not known.

The default branch is therefore wrong, since only `found` with an empty `labels` list means that the file had no label. Svetlana asks for the default to return "not known."